An institutional salesperson must brief a client on an unfamiliar business tomorrow and wonders what background the research team's new report will give him. The report follows Task 5 of the initiating-coverage skill in Anthropic's anthropics/financial-services repository (equity-research plugin), which devotes pages 6-17 to a part called "Company 101". It has eight sections: Company Description, Company History, Management Team, Products & Services, Customers & Go-to-Market, Industry Overview, Competitive Landscape and TAM Analysis, where TAM means total addressable market. If the client asks who runs the firm, the Management Team section gives a 300-400 word bio for each of 3-4 key executives, plus the governance structure. If the client asks about rivals, the Competitive Landscape section covers 5-10 key competitors. He can prepare both answers from those twelve pages.